`access_denied` is what a Sign in with Claude OAuth app (beta) receives when the app is in testing and someone missing from its **Test users** list tries to sign in and then returns to it. That list, in the Claude Console, names the people allowed to sign in during testing. Before returning, the person sees a message saying that the app is in testing.